After merging with a rival, a crossword-puzzle publisher wants its clue-writing tool to encrypt data under the parent company's key in Azure Key Vault. The tool's developer opens the Claude Console looking for a way to replace the old key and can't find one.

None exists. The tool's workspace on Claude Platform has a customer-managed key (CMEK), an encryption key that the customer holds in its own key management service. Attaching one is permanent: it can't be detached or exchanged for another.

The replacement goes through a new workspace. Register the new key with Anthropic, create a workspace, select it on the **Data retention** page, choose the key under **Encryption key**, and save. An Organization Admin does the attaching, before the workspace serves traffic. Then move the tool's traffic over. Access to CMEK comes through Enterprise Frontier Safeguards, which is in beta, or Enterprise Data Controls.